Failed requests should not vanish from a client's output. In the async Python client that Claude reviewed in the May 22, 2025 Claude Cookbook "Memory & context management with Claude Sonnet 4.6", failures were counted but never stored. After the fix, every request appears in the returned list in the same shape, whether it worked or not, and the caller sorts them afterward:

```python
results = await client.fetch_all(endpoints)

successes = [r for r in results if r.is_success]
errors = [r for r in results if not r.is_success]
```

Each `r` is an instance of the `FetchResult` dataclass, which supplies `is_success`.